A family law professor gets an angry message: a former client insists the clinic never mentioned an important step in her case. The student who handled it has graduated, and the professor wants to know what was actually said.

The `/client-comms-log` skill in Anthropic's legal-clinic plugin (Claude for Law School Clinics) names this situation, under the heading of malpractice defense, as a reason to keep a communications log. If a client claims "no one ever told me [X]," the skill says, a dated entry showing otherwise is the answer. It matters to the professor in particular because, as the skill notes, clinical professors carry professional liability on student work, and contemporaneous records, written at the time of the contact, protect them. The skill's log is append-only and dated, so an entry made after that conversation would still stand as written.